**Are small helper scripts inside an Agent Skill a real risk?**

*A teammate's Skill ships with a short Python file and a shell script. I assumed scripts in a Skill run with restricted permissions, so I was going to skip them. Fine?*

No, don't skip them. Scripts in an Agent Skill's directory run with full environment access, which is why code execution is rated High concern in the enterprise risk assessment. Look for files matching `*.py`, `*.sh` and `*.js`.

Before the Skill is deployed, execute those scripts in a sandboxed environment and compare what they produce with what the Skill's description says it does. The aim is to confirm that actual behavior matches the stated purpose. This step applies to your teammate's Skill just as it would to one from a third party.